**Q: I had Claude Code watch a command with Monitor. The watch expired with zero events, but I suspect the command was printing errors the whole time. Does Claude find out?**

On Claude Code 2.1.326 or later, yes. The November 16, 2026 release improved Monitor for this case. When a watch expires without any events and its command wrote to stderr, the standard error stream, Claude is told that this happened and which file holds the output. Both conditions are part of the change: the watch ended with no events, and the command did write to stderr. Since Claude is given the file's location, you can ask it to look there for what the command printed.